A research coordinator, Mei, asks Claude to create a new Zoom document for her lab's weekly notes. The request comes back with `Upstream API returned error status code: 400 ... invalid param`, and she wonders what to change.

The zoom-mcp runbook in the partner-built Zoom plugin, in Anthropic's knowledge-work-plugins repository, lists this error in its quick fixes. Its likely cause is an invalid parameter value that was passed through to the underlying Zoom API, the "upstream" service behind the MCP server.

The fix is to correct the specific argument value. The runbook's own example is `parent_id` for Docs creation on the dedicated Zoom Docs server, which is the kind of call Mei made, so that value is a sensible one for her to inspect. A missing OAuth scope is listed separately in the runbook, under `-32001` errors.